An online tutoring service routes lesson-planning jobs to different Claude models depending on difficulty, all through the Claude API. Its engineer wants every job to carry a token allowance that Claude can pace against, and needs an allowlist for the router.

The feature is task budgets, in beta on the Messages API, set in `output_config.task_budget` and sent with the header `task-budgets-2026-03-13`. The budget is advisory rather than enforced. On the Claude API, the supported models are:

- Fable: Claude Fable 5.2, Claude Fable 5.1, Claude Fable 5
- Mythos: Claude Mythos 5.2, Claude Mythos 5.1, Claude Mythos 5, Claude Mythos Preview
- Opus: Claude Opus 5.6, Claude Opus 5.5, Claude Opus 5, Claude Opus 4.8, Claude Opus 4.7
- Sonnet: Claude Sonnet 5.6, Claude Sonnet 5.5
- Haiku: Claude Haiku 5.5

Other platforms have their own, shorter lists.